The network team at a furniture manufacturer has a ticket form with three blanks: which hostnames, which ports, and which forward proxy settings. A developer who wants Claude Enterprise members to query the factory's parts database has been guessing at the answers and reopening the ticket after each failed attempt.

The developer is deploying a Claude Enterprise MCP tunnel, in which a tunnel client on the company's pod or host connects to the tunnel and receives its requests. Anthropic's Network requirements reference for these tunnels covers the same three things that the form asks for: hostnames, ports, and forward proxy settings. It is at https://platform.claude.com/docs/en/agents-and-tools/mcp-tunnels/claude-enterprise/network-requirements. The developer can fill in the ticket from that reference before deploying the tunnel stack, either with Helm on Kubernetes or with Docker Compose on a Linux host.